**Q: I've built a few API wrappers before and tend to stuff everything in one class. For an app that uses MCP resources with Claude, where should I draw the line between the client and the rest?**

Split it by responsibility. The Model Context Protocol (MCP) client should handle communication with the MCP server, and your application logic should focus on how to use the returned data effectively.

For resources, which are data that the server exposes for use in prompts, the client offers a function such as `read_resource` that requests a URI and parses the response. Your application code calls that function and decides what to do with the result, such as adding a document's contents to the prompt for Claude. This separation of concerns keeps the code clean, since other parts of your application use the client code you write.